**Q: If a pretrained model only continues text, what turns it into an assistant that answers me?**

Fine-tuning does. According to Claude Academy's course on AI capabilities and limitations, pretraining leaves a document completer that predicts what comes next and has no concept of helping anyone. Fine-tuning is the stage that layers assistant behavior on top of that pretrained model. The course names three such behaviors: the model treats your input as a request, it answers rather than rambling, and it declines harmful asks. When an AI model reads your question as something to respond to, or refuses a harmful request, you are seeing behavior that fine-tuning added.